For `authorization_token` on a `github_repository` resource, Claude Managed Agents (beta) sets three rules. The field is required, so every repository mounted in a session needs one. Its value is a GitHub Personal Access Token that has access to the repository. And the API never echoes it: responses that describe the session or its resources do not contain the token that was sent.